A mobile-web developer changes one checkout form and groans at the thought of waiting for the entire test suite to finish before he can move on. He only wants the checks that touch what he edited. TestChimp MCP, available in the Claude marketplace, has a feature for this called Smart-Smoke. As the TestChimp MCP listing describes it, Smart-Smoke executes only the tests that are relevant to a change. For his form edit, that means a run limited to the tests related to that change, with the unrelated ones left out. Smart-Smoke is one part of the QA workflow that TestChimp MCP gives Claude for a repository.